**FeatPaper plugin: a briefing**

FeatPaper is a plugin in the Claude marketplace, listed at claude.com/marketplace/plugins/featpaper. The name appears in three roles on that listing. It is the name of the plugin, the name of the plugin's maker, and the name of the place where the plugin registers documents. The entry credits the maker with the line "Made by FeatPaper" and carries the label "Anthropic verified".

*What it produces.* The plugin makes documents and reports, and it delivers them as PDFs in desktop and mobile forms.

*What it does with them.* Beyond producing the PDFs, the plugin registers them on FeatPaper. The listing states both jobs in a single sentence: "Make documents and reports as desktop and mobile PDFs and register them on FeatPaper."

*When a login is needed.* The listing draws a line between the activities. A person can create documents without logging in, and can download files without logging in as well. Registering uploads is the activity that requires login. The condition therefore falls on the second of the plugin's two jobs: producing a PDF and getting the file are open to someone who has not logged in, while registering an upload on FeatPaper is not.